**Organization settings > Models** (claude.ai/admin-settings/models) is where an Enterprise plan admin disables a model to keep it out of Cowork, the agentic-work tab in the Claude Desktop app, and out of conversations in the new unified Claude experience. Disabling a model there sets an organization model restriction. One setting weakens it: if the admin sees a setting for the **Auto** option and turns it on, members who get Auto can still use disabled models that Auto covers in Chat and Cowork.